A single workspace with your own Google Cloud KMS key is enough that Anthropic might not email the acceptance record for its Business Associate Agreement (BAA). On Claude Models on Google Cloud (Anthropic managed), the fallback is to download the BAA from the **HIPAA compliance** card once you've accepted. Getting that key in place starts with your Anthropic account representative, who enables the feature for the organization before you create, add, verify, and attach the key. The feature is customer-managed encryption keys, or CMEK.